A thread's own `usage` in Claude Managed Agents reports `list_cost` and `active_seconds` for that one thread of a session. These values show what each thread consumed, but they are not components that total up to the session's cost. Two things break the sum: session running time is included in the session figure on top of thread costs, and every figure is rounded separately. The session-level number is the authoritative one.